`BetaManagedAgentsBedrockSessionRosterEntry`: what is it?

It is the type for a session-resolved multiagent roster entry in the Claude Managed Agents beta API for Amazon Bedrock. The type is defined as one other type:

```
BetaManagedAgentsBedrockSessionRosterEntry = BetaManagedAgentsBedrockSessionThreadAgent
```

You meet it in a session's multiagent configuration. The coordinator object, `BetaManagedAgentsBedrockSessionMultiagentCoordinator`, has an `agents` field that is an array of these roster entries, holding the full `agent` definitions that the coordinator may spawn as session threads. When you read an entry from that array, treat it as a `BetaManagedAgentsBedrockSessionThreadAgent`.